**`document_ids`: identifiers your application defines**

`document_ids` is one of two file inputs to `file_upload`, an optional member of the Claude API's browser use tool. It names files that your application has staged for the browser, for deployments where the executor cannot read the application's files. The application decides what the identifiers mean and should resolve them only to files staged for this task. The alternative, `paths`, points to the executor's filesystem, as in `"paths": ["/home/user/uploads/summary.pdf"]`, and needs the same scoping. A call may carry both, and at least one is required.